An IT trainer is preparing a one-page handout for new hires who will use Claude with several connected services. She wants to list every choice they have over how those services load, and say which one they get if they touch nothing.

The handout should describe the **Tool access** setting in a Claude chat, which governs connectors (connected services) and has exactly three modes:

- **Auto** is the default. Claude decides dynamically which connectors to load for the work at hand.
- **Always available** loads every connector at the start of the conversation and uses more conversation space upfront.
- **On demand** holds connectors back until Claude searches for the relevant ones, which may take an extra step.

New hires who never open the setting are on Auto. Anyone who switches modes changes only the current conversation.